Rafael is a regional sales manager who reads Claude's account summaries on his phone between meetings and passes useful chats to his reps. His company has announced that it is leaving Claude Enterprise for a setup that runs on its own cloud provider, and he asks whether his routine will still work.

It won't. The new setup is Claude Desktop on 3P (Claude Desktop on a third-party provider), and Claude runs only in the desktop app there. The app is available on macOS and Windows, and Linux is in beta. There is no mobile app and no claude.ai web app. Users also can't share chats or projects with each other.

Rafael will need to prepare account summaries on his Windows laptop before he travels. To get material to his reps, he can put the files in the file sharing tool the team already uses.